# Five ways to involve the keyboard or the clock in computer use, compared

The Claude API's computer use toolset, `computer_toolset_20260801`, uses a parameter called `text` in several member tools, and its meaning depends on the member.

| Goal | Member | Example `input` | Limit |
| --- | --- | --- | --- |
| Enter literal characters | `type` | `{"text": "Quarterly totals"}` | Goes to the current keyboard focus |
| Press a key or shortcut | `key` | `{"text": "Tab", "repeat": 4}` | `repeat` is 1 to 100, default 1 |
| Keep a key down over time | `hold_key` | `{"text": "shift", "duration": 2}` | Up to 300 seconds |
| Modify one click | `left_click` | `{"coordinate": [500, 300], "text": "ctrl+shift"}` | Held for that click only |
| Pause | `wait` | `{"duration": 5}` | Up to 300 seconds |

The first two rows are easy to confuse. Given `"ctrl+s"`, `type` enters those characters as written, whereas `key` presses the combination. Other valid `key` values include `"Return"` and `"alt+Tab"`.

Rows three and four differ in how long the key stays down. With `hold_key`, `duration` decides. On a click or scroll, the modifiers in `text` last only as long as that action. The click members, `left_click`, `right_click`, `middle_click`, `double_click`, and `triple_click`, accept `shift`, `ctrl`, `alt`, `super` (the Command or Windows key), or a `+`-joined mix. Their `coordinate` is optional and falls back to the cursor's current position.

A `wait` call suits moments such as an application loading before the next action.

The keyboard is also a fallback for the mouse. Dropdowns and scrollbars can be tricky for Claude models, such as Claude Opus 5.5, to operate through mouse movements. If you see that problem, prompt Claude to use keyboard shortcuts.